**Access Transparency on Bedrock, Foundry, or Google-managed Claude: possible?**

None of the three is covered. Access Transparency is Anthropic's audit record of its personnel's access to your content, delivered through the Compliance API. On Microsoft Foundry it is not available. Amazon Bedrock and Claude Models on Google Cloud (Google managed) are operated by partners, so look to each platform's own transparency controls.

Two similarly named offerings are easy to confuse with these. Claude Platform on AWS and Claude Models on Google Cloud (Anthropic managed) are both covered, and they generate their events in the Compliance API.